PD-L1, short for programmed death ligand 1, is an immune-checkpoint ligand encoded by the gene *CD274*. Several approved antibody drugs block it. The receptor PD-1 engages a face that lies on PD-L1's N-terminal IgV domain. That domain of the human protein is the public sample target for Binder Gauntlet, the binder design guide in Anthropic's life-sciences GitHub repository.